**Is there a slash command for IRR and MOIC sensitivities in Anthropic's finance repo?**

Yes. The private-equity vertical plugin in Anthropic's GitHub repository anthropics/financial-services includes `/returns`, a slash command that builds sensitivity tables for IRR (internal rate of return) and MOIC (multiple on invested capital). It is defined in `plugins/vertical-plugins/private-equity/commands/returns.md`, which opens with this front matter:

```yaml
---
description: Build IRR/MOIC sensitivity tables
argument-hint: "[company or deal parameters]"
---
```

The argument hint indicates what to type after the command: a company or the parameters of a deal. The repository's README cautions that nothing in it constitutes investment advice and that users are responsible for verifying outputs.